# Certification interview: running the MCP tunnel under Argo CD

*A lead questions an engineer before granting sync rights to the team's Claude Enterprise MCP tunnel.*

**Lead:** Someone asks for a value change. Where do you make it?

**Engineer:** In the values of the Argo CD Application. Helm and `kubectl apply` installs edit `values.yaml`, and Docker Compose installs edit `config/`, but ours lives in the Application. After the edit I start a manual sync and watch the rollout:

```bash
kubectl -n mcp-tunnel rollout status deployment/mcp-tunnel
kubectl -n mcp-tunnel get pods -l app.kubernetes.io/component=gateway
```

**Lead:** Would those commands work on any install?

**Engineer:** On one with the default name. `mcp-tunnel` there is the namespace and the deployment, and it is also the Helm name. With another install name, I would replace it throughout.

**Lead:** Now it's a new release, not a value.

**Engineer:** I begin with the upgrade procedure, which verifies and prepares the release, and I don't touch the chart setting until its checks pass. On Argo CD 3.1 or later I put the digest in `targetRevision`. On anything earlier I copy the verified chart to a registry we control, one with immutable tags, and set the exact version.

**Lead:** You open the tunnel's page in claude.ai and find no **Connect tokens** section.

**Engineer:** Then it's a research preview tunnel. A **Beta** badge or **Beta token** would tell me the same. I read the guidance on upgrading from research preview before deploying.

**Lead:** And a procedure that says nothing about Argo CD?

**Engineer:** I follow its Helm instructions.